Imagine a travel-planning agent on the Claude API whose summary omitted a date that a later turn relied on. The fix is to supply instructions that take the place of the default ones, known as a custom summarization prompt. Later the same conversation, now opening with a compaction block that holds the summary, becomes long again, and the application can compact it again. Both moves belong to compaction on demand, which is in beta.